**Memo to organization admins: how your web settings reach Managed Agents sessions**

Changes that you make to the organization's web search and web fetch settings affect agents running on Claude Managed Agents. Those settings are on the Console's Capabilities page, `https://platform.claude.com/settings/capabilities`. Please keep four points in mind before editing them.

1. **Switching a tool off does not end sessions.** If you disable web fetch, every `web_fetch` call hands the agent an error result, and the session continues. Web search behaves the same way. Tell agent owners first, since their sessions will keep running without the tool's output.

2. **Organization domain restrictions combine with each tool's list.** For `web_search`, a result is returned only when both the organization's list and the tool's own list allow it. For `web_fetch`, exclusion by either list produces an error result, and the test covers any URL that a redirect leads to as well as the one requested.

3. **An agent can have two lists, one per tool.** Developers configure `web_search` and `web_fetch` separately. A single toolset might restrict search with an `allowed_domains` list of `["docs.example.com", "arxiv.org"]` and give fetch a `blocked_domains` list of `["ads.example.com"]`. When a developer reports a missing site, ask which tool was involved.

4. **The environment may not be filtering anything.** Both web tools run on Anthropic's servers no matter which environment type a session uses. Self-hosted environments and environments with `unrestricted` networking do not limit the hosts that these tools reach. Only `limited` networking does, by way of its `allowed_hosts` list.